The owner of a small fabrication shop sees "SENDABLE" over a supplier email and wonders if it has already gone out. On another draft, there's no email address for the supplier anywhere in his records.

The `supplier-quote-request` skill in the Claude for Manufacturing plugin gives the word a narrow meaning. `SENDABLE` goes on a supplier email only when nothing holds the draft. It means ready for the buyer to send, and never that anything was sent. The buyer sends every email, so the owner still has to send it himself.

For the supplier with no address, the skill calls for a placeholder, never an invented address:

```
[recipient: not on file]
```

Having no contact address on file is also one of the conditions that hold a draft, so that email is labelled HELD rather than SENDABLE.